Declan sends the same long product manual to Claude over and over from his Python service. He assumed Claude would notice the repetition and skip redoing the work, but nothing in his results suggests any reuse.

What he wants is prompt caching, and it has to be switched on by hand. As Claude Academy's course on Claude with Google Cloud's Vertex AI teaches it, work done on messages is not cached automatically. The developer adds a cache breakpoint to a block:

```python
user_message = {
  "role": "user",
  "content": [
    {
      "type": "text",
      "text": manual_text,
      "cache_control": {"type": "ephemeral"}
    }
  ]
}
```

Here `manual_text` holds Declan's manual. Work for everything up to this breakpoint is cached, and later requests use it when that content is identical. The manual must also meet the model's minimum length, which is 4,096 tokens for Claude Haiku 4.5.